**An artifact read stops at the proxy in Claude Code**

Suppose `HTTPS_PROXY`, or a related proxy variable, points Claude Code at a proxy, and Claude tries to read an artifact. If that proxy won't open a tunnel to the host that serves artifact content, the read fails and nothing gets past the proxy. Claude Code v2.1.238 and later report the situation with a message such as `the proxy refused the connection to the artifact's content host (HTTP 502)` or `artifact content fetch failed (proxy refused the connection: HTTP 407)`.